Getting from an empty PHP directory to running Anthropic's Claude Managed Agents examples starts with Composer and involves one version check. The check is that the Anthropic PHP SDK is at 1.0.0 or later, which those examples need. The installation covers two packages, the SDK and Guzzle, whose Composer names are `anthropic-ai/sdk` and `guzzlehttp/guzzle`:

```bash
composer require "anthropic-ai/sdk" "guzzlehttp/guzzle"
```

Once they are installed, code imports the client with `use Anthropic\Client;`.